`AnthropicAWS` goes by a different identifier in several SDK languages. This beta client for Claude Platform on AWS appears as follows:

| Language | Identifier |
| --- | --- |
| C# | `AnthropicAwsClient` |
| Go | `anthropicaws.NewClient()` |
| Java | `AwsBackend` |
| PHP | `Anthropic\Aws\Client` |
| Ruby | `Anthropic::AWSClient` |
| Rust | `aws::Client` |
| TypeScript | `AnthropicAws` |

Capitalization varies: TypeScript writes `Aws`, while Ruby writes `AWS`.